A Google Workspace user can have aliases alongside a main address, which needs attention when Claude handles sign-in through SAML and provisioning through SCIM. The admin should confirm that what SCIM sends for such a user is the same as that user's primary Google email. On Claude Enterprise plans and eligible Console organizations using both mechanisms, the rule is that SAML and SCIM each rely on one attribute, `primaryEmail`.